**How do we buy Gamma, and can our Anthropic commitment go toward it?**

Gamma, the visual communication platform powered by Claude, is available through the Claude Marketplace, and its listing there carries a "Request to buy" option. If your organization has an existing Anthropic commitment, you can apply that commitment to Gamma. The condition matters: this option is described for organizations that already have such a commitment in place. The listing also invites prospective buyers to contact the team to find the right path for their organization.